Inline visuals from Claude, the diagrams and interactive views built inside a chat answer, become more focused when you mention what you already understand. One line is enough. Claude skips that material and spends more of the visual on the unclear part. A student who says they know a planet speeds up near the sun, but not the reason, gets the reason animated.